Shared customers, complementary products and overlapping technology vendors count as synergy signals in an acquisition profile made with the S&P Global tear-sheet skill. Customer concentration, key-person dependency and technology debt indicators are treated as key risks. Geography, employee count and number of products indicate integration complexity, and a multi-country footprint is considered harder. A fourth theme, open questions, lists what the team would need to diligence ahead of a bid. Together these four themes make up Integration Considerations in the skill's Corporate Development (Corp Dev) template.